**Cache writes that jump when the user speaks again**

Usage logs can show steady cache behavior through a tool loop and then a large `cache_creation_input_tokens` value, the count of tokens written to cache, on the turn where a person sends ordinary text. With thinking enabled on a Sonnet model before Claude Sonnet 4.6, an Opus model before Claude Opus 4.5, or a Haiku model up to Claude Haiku 4.5, this is expected. A non-tool-result user message makes the Claude API strip earlier cached thinking blocks, so all messages past the first stripped block drop out of cache.